**Q: My days go to proposals, hiring, stock and a very full inbox. Does Anthropic's Small Business plugin have skills outside finance and marketing for that kind of work?**

A: Yes, three of its smaller groups apply. Customers & proposals has four skills: contract-review, grant-rfp-writer, proposal-builder and ticket-deflector. Operations & hiring has five: hiring-screener, inbox-manager, inventory-planner, job-post-builder and restock. Briefings has two: business-pulse and monday-brief. You reach them by describing the need to Claude, and the README's example phrases include "Quote this job," "Go through my email," "Write a job post," "Reorder" and "Monday brief."